A logistics dashboard has one service in Python and another in Go, both charging Claude calls to customers' own organizations. Each parses raw response bodies by hand to learn why a call was refused.

The Anthropic SDK exposes this directly for linked billing (Claude Platform OAuth, in beta). The developer catches the error class for the HTTP status, then reads the code from `error_code`. The equivalents are `errorCode` in TypeScript, `ErrorCode` in C#, `ErrorCode()` in Go, `errorCode()` in Java and `getErrorCode()` in PHP.

In SDKs other than Go, a class covers every error with its status. The Python service's `PermissionDeniedError` handler therefore receives all `403` errors and uses `error_code` to separate them. Go has a single type, `*anthropic.Error`, for every status, so the Go service checks `StatusCode` and then calls `ErrorCode()`.